Where a request from Claude's Office add-ins travels tells you which deployment mode is in use. If it passes through an LLM gateway, Microsoft Foundry, Google Cloud Vertex AI, or Amazon Bedrock, then Claude for M365 is deployed on a third-party platform. If people sign in using their own Claude accounts and the request reaches Claude directly, the deployment is the mode called Anthropic first-party.